**The cloud environment of a Claude Code scheduled task**

A cloud environment controls three things for a Claude Code cloud scheduled task: network access, environment variables, and setup scripts. Every scheduled task uses one. The task inherits the environment's network policy on every run, so the hosts that a run can reach depend on how the environment is configured. Cloud scheduled tasks, which were formerly called routines, are in research preview, and their behavior may change.